`POST /v1/sessions/{session_id}/events` is the Send Events endpoint of Claude Managed Agents, a beta part of the Claude API. The `session_id` path parameter is a string identifying the target session, and the request body carries an `events` array with the events to deliver to it.

```bash
curl https://api.anthropic.com/v1/sessions/$SESSION_ID/events \
    -H 'Content-Type: application/json' \
    -H 'anthropic-version: 2026-10-21' \
    -H 'anthropic-beta: managed-agents-2026-04-01' \
    -H "Authorization: Bearer $ANTHROPIC_API_KEY" \
    -d '{
          "events": [
            {
              "content": [
                {
                  "text": "Where is my order #1234?",
                  "type": "text"
                }
              ],
              "type": "user.message"
            }
          ]
        }'
```